**We never set `CMA_SANDBOX_MAX_IDLE`. How long do I pause before restarting the stack?**

*Docker Compose, self-hosted Claude Managed Agents, turning on the file store for the Files API.*

Two minutes. If the variable were set, you would wait 1 minute longer than its value. The order of the steps matters:

1. Stop your clients.
2. From a separate terminal, check that no session is `running`.
3. Wait the 2 minutes, or 1 minute beyond `CMA_SANDBOX_MAX_IDLE`.

The pause gives idle sandboxes time to save their memory store files before you restart the server and the sandbox service. Follow the same steps any time you change `files.store` later. The Files API is in preview on self-hosted servers.